**Auto-reload in Claude Console**

Auto-reload is an optional Claude Console setting for API credits. When it is enabled on a Console account, additional credits are added automatically whenever the balance runs low. It is managed in the Console Billing settings, not through Claude Code, so a person who wants to avoid automatic credit purchases checks and adjusts it there. For a Pro, Max, or Ultra subscriber working in Claude Code, auto-reload matters only after they have chosen to use API credits.